One cent is the effective fee each time Claude completes a web lookup on the Claude API, because the rate is $10 USD per 1,000 searches. A support bot that triggers 400 searches in a day, 20 of which fail with errors, pays for 380 of them, or $3.80, plus the standard token costs of the retrieved content. A long result list does not raise the search fee, since every search is one use whatever it returns. The feature behind this charge is the web search tool, named `web_search`.